**Rolling back is not the mirror image of upgrading**

Imagine a Messages API conversation that starts on `claude-fable-5-1`, moves to `claude-fable-5-2`, and is later rolled back. The first move loses no reasoning, as the newer model reads what the older one produced. The rollback does lose some: whatever Claude Fable 5.2 reasoned in between is unreadable to Claude Fable 5.1, and the API drops it without raising an error. The asymmetry comes from one-way compatibility of thinking blocks, the content that holds a model's reasoning.